The Claude Console is visited for two tasks when you provision an MCP tunnel on Claude Platform, a research preview feature, by hand: copying the tunnel token and registering your CA. You create that CA and its server certificate yourself, and `openssl` is one tool for it. The token and certificate then go to the proxy and cloudflared containers as secrets. Since the automated setup component never runs, this mode is known as Manual, or the manual flow.